An assistant for a video studio starts a render, tells the editor "The render has started", and never reports back. The application answered the render call with a `tool_result` whose `status` is `"running"`, which is how async tools on the Claude Messages API leave a slow call open. The bug sits in the loop condition, `while stop_reason == "tool_use"`. A loop that exits on `end_turn` fails the same way.

Claude can end its turn while a call is still running, because it has something to tell the user and no tool to call. That is normal and doesn't finish the work. The loop has to stay alive, wait for the render, and send its result in a new `user` message for the same call:

```json
{ "role": "user", "content": [
  { "type": "tool_result", "tool_use_id": "toolu_01", "content": "Render finished." }
] }
```